The Enterprise Frontier Safeguards (EFS) eligibility list is released in versions, and a platform that offers EFS should check for a new one. The newest version applies to customers the platform hasn't yet given an eligibility mark. It doesn't undo earlier eligibility: a customer who was eligible when the platform first served them with EFS stays eligible after coming off the list, unless Anthropic tells the platform otherwise.